# Interview prep: strict tools in complex Claude API requests

These prompts test knowledge of strict tool use, enabled with `strict: true` on a tool definition so that inputs follow its JSON Schema. A "mismatch" is a strict call that breaks its schema or names a client tool that isn't in the request.

**"Inference hooks govern a request that includes MCP tools. What can a mismatch do?"**
A strong answer: the response can stop with `schema_enforcement_failed` instead of running the server tools or MCP tools. The candidate should add that the response is discarded and its calls aren't run.

**"The same request is streamed. How does the strict input show up?"**
Under Inference hooks, the whole call arrives at the end. Requests with a JSON output format behave that way too. In general, input can come either all at once or parameter by parameter, and the client should support both.

**"Can a strict server tool run on a call that doesn't match?"**
The rule says no: it runs only on a matching call. Full marks require naming the exception, which is code execution.

**"After a mismatch, why might output tokens seem to go missing?"**
Thinking that the response doesn't return can count toward the output token limit. The response might also include no more thinking blocks from then on.

**"What about context management features?"**
Two of them can pause. Compaction at a token threshold and tool result clearing might not run again until the next request. Listen for "might" in the answer, because these effects are possible and not certain.